`claude-lock.json` is the file in which `ant apply` records every resource ID for Anthropic's road trip planner quickstart, and the app reads it. Since `ant apply` never touches a secret, `setup.sh` puts the two vendor keys into the vault as credentials afterwards. The `anthropics/claude-quickstarts` repository ignores the lock file because every reader creates their own resources. For a project of your own, the quickstart's README advises committing it.